**Finding the fast mode control in a cloud session**

To reach fast mode from a cloud session in Claude Code on the web, open the model menu in the composer. If the plan you are on lacks fast mode, or the model you picked does not support it, the control will not be there. Otherwise the menu displays the Fast mode switch, which version 2.1.281 introduced on September 23, 2026.